An admin who needs to draft and roll out a simple AI use policy, or who wants to understand how Claude handles the organization's data, is the audience for Anthropic's Claude Academy tutorial "Claude for Nonprofits: Data handling and your AI use policy." An organization's own AI policy is also what Claude draws on when a staff member asks "Can I use Claude for this?" That policy check is part of the Claude for Nonprofits plugin.